Before writing adapter code that wraps each tool of an MCP server so a Claude agent can call it, check which SDK the project uses. In C#, Go, Java, PHP, Python, Ruby and TypeScript that conversion is already provided: the SDK turns the server's tools into tools for its tool runner, the beta helper that calls the Claude API, executes requested tools and feeds results back. Use the built-in conversion and skip the hand-written bridge.